A tutor learns that the checking agent found a flaw in a candidate Putnam proof. She asks what happens next and whether repairs go on indefinitely.

Step 6 of the math-olympiad skill (`anthropics/claude-plugins-official`) launches a reviser agent when verification finds a hole. The reviser receives the cleaned solution, which is the proof without the solver's thinking, and the verifier's hole report. It still has no access to the original thinking, so it works from the hole and does not reread how the solver got there. Up to 3 revise cycles are allowed, and the verifier vote is then re-run on the revised proof. If the hole is fundamental, meaning the approach doesn't work, the reviser says so and returns "Verdict: no confident solution" along with whatever partial progress remains.